A senior commercial counsel is tempted to rush through setup with vague answers. She also fears being locked into whatever she types, since some positions are still under discussion.

The cold-start-interview skill of the commercial-legal plugin, in Anthropic's claude-for-legal repository, explains why detail is worth the time. Every command in the plugin reads from the plain-text configuration that the interview writes. A generic configuration gives generic output: default playbook positions, a default escalation matrix, a default house style, and "a review that feels like it was written for someone else's contracts team." According to the skill, the more specific her answers, such as the real LoL (limitation of liability) cap, real escalation thresholds and real one-thing deal-breaker, the more the outputs will feel like her team's.

She is not locked in. The orientation states, "Everything you answer can be changed later."